# Briefing: Marketing Phrases That Read as Promises

Several everyday phrases commit a company to more than their writers may intend, according to the marketing-claims-review skill in the product-legal plugin of Anthropic's claude-for-legal repository.

**Security and compliance wording.** The skill files these under specific factual claims, meaning measurable, specific statements that a reasonable person might rely on. "Enterprise-grade security" prompts the question of what it means, for instance whether it refers to SOC 2. Unless it is spelled out, it is a promise. "HIPAA compliant" is described as a contractual promise: a BAA (business associate agreement) must be available, and the product must actually be configured for it.

**Indirect versions of the same message.** "Built for healthcare" never mentions HIPAA, but it implies HIPAA compliance, so the skill says to clarify or qualify it. "Finally, a secure alternative" implies that competitors are insecure, and the suggested replacement is "Finally, security you can verify".

**Trust signals.** Customer logos displayed without context imply that those companies endorse the product. "Customers include..." is acceptable, while "Trusted by..." implies more. When a number is attached, as in "Trusted by 10,000 companies", the figure must be an actual count of companies currently trusting the product and not a total of cumulative signups.

**Performance numbers.** A study or customer data with a disclosed sample should stand behind "Saves 5 hours per week". Benchmark data, a disclosed methodology and a date should stand behind "50% faster than [competitor]".

**Guarantees.** "Guaranteed" creates warranty exposure. The skill allows it only where the company actually offers a guarantee with terms.